**Model IDs for the Cookbook's Haiku sub-agent recipe?**

Two IDs appear in the Python code of the Claude Cookbook recipe "Using Haiku as a sub-agent." The extraction sub-agents, the model calls that each read one quarterly earnings report, use `claude-haiku-5-5` (Claude Haiku 5.5). The orchestrator, the model that writes the sub-agents' prompt, uses `claude-opus-5-5` (Claude Opus 5.5). The Haiku ID is stored in a constant named `MODEL_NAME`, while the Opus ID is passed directly in the call that generates the prompt:

```python
from anthropic import Anthropic

client = Anthropic()
MODEL_NAME = "claude-haiku-5-5"

# Orchestrator call; messages holds the request to Opus
response = client.messages.create(model="claude-opus-5-5", max_tokens=2048, messages=messages)
```